**Q: I manage Claude Desktop for our company. Is there a config key to pick the update channel, and one to preset the Quick Entry shortcut?**

Both keys exist. Claude Desktop v3.1623.0 (2026-10-20) added them to managed configuration. `releaseChannel` (Release channel) is an enum that takes `stable` or `staggered`. `quickEntryDefaultShortcut` (Default Quick Entry shortcut) is a string.

Those are the MDM key names, used for plist or registry deployment. For a local file or bootstrap remote configuration, use the JSON shape, in which the two keys sit under different parents: `releaseChannel` under `autoUpdate`, and the shortcut under `workspace`.

```json
{
  "autoUpdate": {
    "releaseChannel": "<stable|staggered>"
  },
  "workspace": {
    "quickEntryDefaultShortcut": "<string>"
  }
}
```

Replace each placeholder with your chosen value.